One server, two products, two tunnels: that is the count when a private Model Context Protocol (MCP) server has to work in both Claude Platform and Claude Enterprise. Suppose your colleagues already use the server in claude.ai and you now want a Messages API app to use it too. You would get access on Claude Platform, where the feature is in research preview, and then set up a second MCP tunnel for that product.